Counting people or workspaces gives the wrong number of records for Claude API attribution; count end customers. A client company with fifty staff whose traffic runs through two of your workspaces still needs just one record, sent on all of its requests, since ownership sits at the organization level and the ID works across that organization's workspaces. It won't work through a workspace with a different one attached, and you can't swap out or remove such an attachment. This record is the user profile.